**Can Haiku 5.5 give advice, or only receive it?**

*New here. I'd like a small model as the advisor. Are `claude-haiku-5-5` and `claude-sonnet-5` allowed in that slot?*

Yes, for five executors. The Claude API advisor tool (beta) pairs an executor, the request's top-level `model`, with an advisor named in the tool definition. `claude-sonnet-5` and `claude-haiku-5-5` share one list of executors that they can advise: `claude-haiku-4-5`, `claude-sonnet-4-6`, `claude-sonnet-5`, `claude-haiku-5-5` and `claude-opus-4-6`.

The list stops at Opus 4.6. Neither model is a valid advisor for `claude-opus-4-7`, `claude-opus-4-8` or any other executor, and an invalid pairing returns `400 invalid_request_error`. This definition works with a `claude-opus-4-6` request:

```json
{
  "type": "advisor_20260301",
  "name": "advisor",
  "model": "claude-haiku-5-5"
}
```